**Quick one: after the Claude Console redesign, I still check my credit balance somewhere in the sidebar, right?**

No, look at the top of the screen. In the Claude Console's new navigation, the credit balance appears in a new top bar, which also holds search and docs. The sidebar's job is to organize Console pages into sections, such as Messages and Agents. So when you want to see how much credit you have, run a search or open the documentation, the top bar is where all three are found.